# Choosing which settings files on disk an agent reads (Python Agent SDK)

An agent built with the `claude-agent-sdk` Python package can pick up configuration from settings files on the filesystem. The developer selects among those files with a list of strings, and three strings are valid: `"user"`, `"project"` and `"local"`. The list goes in `setting_sources` on `ClaudeAgentOptions`:

```python
from claude_agent_sdk import ClaudeAgentOptions

options = ClaudeAgentOptions(setting_sources=["project", "local"])
```

The type that describes each entry in that list is named `SettingSource`, defined as `Literal["user", "project", "local"]`.